An admin may assume that an organization with a zero-retention arrangement can skip the cautious first phase after turning on Enterprise Frontier Safeguards (EFS), which is in beta. That assumption is wrong on Claude Models on Google Cloud (Anthropic managed). Sealed Safety Data might reach Anthropic-managed storage before the chosen bucket is in effect, whether or not the organization holds that arrangement. So the new workspace gets only test requests with no sensitive data in that window, even under Legacy Zero Data Retention (ZDR).